Someone who has never used Cowork is the intended audience for an introductory Anthropic session that answers basic questions: what the product is, how a person begins using it, and how to get the most value from it as an agentic partner. That beginner-oriented overview is the webinar "Building your first workflow with Cowork," which Anthropic's Customer Success Team presents.